`order_by` ranks the rows returned by Claude Platform's Usage and Cost Analytics API (beta), placing the largest first. When `time_bucket_width` is set, `order_by=time` produces a time series that begins with the newest bucket. Adding `order=asc` flips it to begin with the oldest.

```
time_bucket_width=1d&order_by=time&order=asc
```

Buckets with no data produce no row, so the series can have gaps.